Verification of Claude Ultra accounts is an automatic process that Anthropic runs to help prevent fraud and abuse. It uses factors like account and payment history. An unverified Ultra account has a temporary limit, which Anthropic removes automatically once the account is verified, so the user has nothing to do. Verifying a phone number at checkout is a separate step and doesn't remove the temporary limit.